Claude Tag keeps four kinds of data until a deleting action in Slack or in the Claude admin settings removes them: routines (scheduled and run-once tasks) that haven't ended, memory, workspace and channel scopes, and the account links between members' Slack and Claude accounts. Session transcripts follow the same rule with one exception, which is that a retention period can also delete them.